**`docker compose logs` for tracing a tunnel failure**

`docker compose logs --since 15m` prints the recent history you need when a request through a Claude Enterprise MCP tunnel fails on a Docker Compose install. Run it once for the tunnel client and once for the proxy:

```bash
docker compose logs --since 15m tunnel-client
docker compose logs --since 15m mcp-proxy
```

Both commands belong in the install's deployment directory, which is the default location for all Docker Compose diagnostic commands unless a step names another place. If the tunnel is a research preview tunnel, these instructions hold only on release 3.0.0 or later.